# Questions developers ask about streamed tool runs in the Anthropic Python SDK

**Does the tool runner have to wait for a whole reply, or can it stream?**

It can stream. The tool runner is the beta helper in the `anthropic` Python SDK that you reach through `client.beta.messages.tool_runner(...)`. Add `stream=True` to that call, and every pass through the runner's loop gives you a stream for one turn. You read that stream one event at a time.

**Where do I get the complete message for a turn?**

Call `get_final_message()` on the stream for that turn. It returns the message accumulated from the turn's events.

**What makes tool arguments arrive while Claude is still writing them?**

Eager input streaming does, and the tool itself opts in. For runner tools, put the option in the decorator:

```python
@beta_tool(eager_input_streaming=True)
def save_notes(title: str, body: str) -> str:
    """Store a note under the given title."""
    ...
```

The input for `save_notes` then streams as it is generated. This option has a cost: the server stops validating the tool's input once eager streaming is on.

**Who handles a turn that ends with `pause_turn`?**

`pause_turn` is the stop reason returned when a server-side tool reaches its iteration limit. Starting with `anthropic` 1.1.0, the runner resumes such a turn without help from your code. Releases before 1.1.0 do not resume it, so check which version is installed.

**What happens if the text answer is cut short?**

The runner does nothing special with it. A truncated text answer is the final message of the run, and `get_final_message()` on the last stream returns it.